**Why Google Drive, Gmail and Microsoft 365 are missing from transfer counts**

The Google Drive, Gmail and Microsoft 365 connectors do not appear in the per-user file transfer totals that Claude Enterprise organizations retrieve, since file content passed to or from a connector within a tool call is excluded. Transfers also go unreported for days on which the user did nothing else. What remains is completed downloads into, and completed uploads from, any product. `GET /v1/organizations/analytics/users` reports them to `read:analytics` keys as `connector_file_download_count` and `connector_file_upload_count`.